**An 18% premium from two multiples**

An 18% implied control premium results when a company with $450M of LTM (last twelve months) EBITDA is valued twice. At a 13.0x EV/EBITDA multiple from precedent M&A deals, enterprise value is $5,850M; at an 11.0x multiple from publicly traded comparables, it is $4,950M. Dividing the first figure by the second and subtracting 1 gives the premium. The numbers are illustrative, and the method works the same way for any target's LTM EBITDA and pair of multiples. This worked calculation comes from the valuation-methodologies reference in the initiating-coverage skill of the equity-research plugin, in Anthropic's anthropics/financial-services repository.